`memory` is the name of the Claude API tool that persists state across conversations, and its type is `memory_20250818`:

```json
{
  "tools": [{ "type": "memory_20250818", "name": "memory" }]
}
```

The agent's other tools are added alongside it in that same array, and they do the work. It suits any agent that has to remember prior sessions, for instance a support agent recalling a customer's earlier issues or a project assistant tracking decisions made last week.